**Read access in Claude Code cloud sessions can't be fully locked**

No full lock exists for what a Claude Code cloud session can read, according to Anthropic's November 23, 2026 guide to securing coding agents. A developer remains able to upload a local repository from the terminal, for instance. Admins still have two partial controls. The first is the baseline of Read deny rules, identical to those applied to local sessions. The second determines which repositories a session may clone and push, and it works by restricting the Claude GitHub App to approved repositories.